**`thinking-binding-controls-2026-08-01`**

The `thinking-binding-controls-2026-08-01` beta header adds two capabilities for replayed thinking blocks. First, the response reports dropped blocks in an `input_transformations` field, for example a Claude Fable 5.1 or Claude Mythos 5.1 block that was replayed to an earlier model. Second, you can set `prefix_mismatch_behavior`, which chooses whether to reject or drop blocks that fail the prefix check. That check, run on Claude Fable 5.1, tests whether `system`, `tools`, or an earlier message changed before the block.